`blocked by enterprise policy` is a message that a Claude Code user can see for a plugin marketplace, which is a catalog of plugins that Claude Code fetches from a git repository, a URL, or a local path. Behind the message is a policy setting of the user's organization. An administrator who receives such a report troubleshoots it by finding which setting produced the block.